When each request to one particular route produces a handshake failure in the proxy log of a Claude Enterprise MCP tunnel, look at how that route is spelled. An underscore falls outside what a wildcard certificate covers, so Anthropic rejects the proxy's certificate and the proxy writes `tls handshake failed` every time. Hyphens are the separator to use in the route name. On a tunnel in research preview, the fix applies to release 3.0.0 and later.